**Q: Letting an agent write its own memory makes me nervous. Should I snapshot the Claude Managed Agents memory store myself before every session so I can see what changed?**

The platform already keeps that history. A memory store (beta) holds text documents called memories, and every change to a memory produces a memory version. Versions are immutable, so a later write does not alter the earlier record.

That gives you two things for everything the agent writes. One is an audit trail: the versions show how a memory changed over time. The other is point-in-time recovery: if a session leaves a memory in a bad state, the earlier content is recoverable from its version history. Use memory versions when you need to review or undo the agent's edits.